"People paste the invite link, and then they still ask me what the password is," complained the receptionist at a yoga studio that streams classes through its own web page. The studio's developer looked for a way to fill in the password field automatically.

An invite link can carry the password in a `pwd=` parameter. The invite-link helper in the Zoom Meeting SDK Web skill, from the partner-built Zoom plugin in Anthropic's knowledge-work-plugins repository, pulls it out when a link is pasted into the meeting number field. Inside that field's `input` listener it matches `/pwd=([\d,\w]+)/` and copies the captured value into the password field:

```javascript
document.getElementById('meeting_number').addEventListener('input', (e) => {
  const pwdMatch = e.target.value.match(/pwd=([\d,\w]+)/);
  if (pwdMatch) {
    document.getElementById('password').value = pwdMatch[1];
  }
});
```

When the pasted text has no `pwd=` match, the `if` check leaves the password field untouched.